# Hosts missing from the Egress list in Claude Desktop on 3P

Claude Desktop on third-party (3P) has an **Egress** section in its in-app configuration window. It computes a firewall allowlist from the current settings and can export it as a text file. That list can omit the hosts of four features, and an administrator has to allow those hosts on the perimeter firewall whether or not they appear.

**Local Microsoft 365 connector.** Once it is configured, allow `login.microsoftonline.com`, `graph.microsoft.com`, `*.svc.ms`, and the SharePoint and OneDrive hosts of your tenant. GCC High and DoD have their own hosts, which the connector's setup steps list.

**Automatic plugin updates in local Code sessions.** Allow the host of every plugin marketplace with auto-update on, plus the hosts that its plugins come from, such as `github.com`. From Claude Desktop 20.3155.0, or from 19.39161.0 with the Enterprise Admin Console, an SSH host must also reach these hosts for the plugins installed on it.

**Sign in with Claude Console.** This is the path for the Claude API when no static key or credential helper is configured, and it opens the sign-in and approval pages in the user's default browser. It needs `platform.claude.com`, `hcaptcha.com`, `*.hcaptcha.com`, and `challenges.cloudflare.com`.

**Import from claude.ai.** When `claudeAiImport` has `enabled` set to `true`, allow `claude.ai`, `assets-proxy.anthropic.com`, `captcha.claudeusercontent.com`, `hcaptcha.com`, `*.hcaptcha.com`, `challenges.cloudflare.com`, `api.anthropic.com`, and `storage.googleapis.com`.

The last two features share a conditional addition. If users sign in with single sign-on, to Claude Console in one case or to claude.ai in the other, also allow `api.workos.com`, `auth.workos.com`, and `sso.claude.com`.